`user_id` and `workspace_id` are two required string arguments of `anthropic_workspace_member`, the Anthropic Terraform provider's resource for a user's membership in a Workspace. The first holds the ID of the User and the second holds the ID of the Workspace. Neither can be updated in place. A change to either value replaces the resource, which means it is destroyed and then re-created. In the configuration below, editing the first or second argument triggers that replacement.

```terraform
resource "anthropic_workspace_member" "example_workspace_member" {
  workspace_id   = anthropic_workspace.example_workspace.id
  user_id        = "user_01WxYzAbCdEfGhJkMnPqRsTu"
  workspace_role = "workspace_admin"
}
```